Java and Ruby SDK users get an error when a Claude structured outputs schema includes a map, dictionary, or record type. Such a type names no keys, and Claude can return only keys that are listed. The Python and TypeScript SDKs handle the same situation differently: they send the field as an object with empty `properties`, for which Claude can return only `{}`.